**Restricting where the model can navigate a browser**

By default, nothing examines the addresses the model opens with the `navigate` tool of the Anthropic Python SDK's browser toolset (`browser_toolset_20260801`, on `client.beta.messages`), and the SDK ships no URL policy. To add a check, write a callable that takes `(context, url)` and returns `None`, then hand it to your driver as `url_policy`. Do this for any run that is not on a throwaway browser profile. A redirect, a subresource load or a page-initiated navigation slips past this check, because only the model's requested address is submitted to it.

```py
# MyBrowser is your driver; my_url_policy is your (context, url) -> None function
browser = MyBrowser(backend, url_policy=my_url_policy)
```